A person who holds membership in Model Context Protocol (MCP) governance and moves to a new employer should not break the project's continuity, and that is one reason membership was attached to the individual and not to the company. The same choice was meant to prevent capture by any one organization and to keep protocol integrity above corporate interests in decisions. This individual-membership rule comes from SEP-932, the Specification Enhancement Proposal created on 2025-07-08, which is a historical record and omits later changes.